**Decision guide: does this Claude task need extended thinking?**

Extended thinking lets Claude work through a problem before it responds. It pays off on some tasks and wastes time and tokens on others, so the kind of task should drive the choice.

*Use it when the task is one of these:*

- Math or multi-step logic.
- Debugging code.
- Regulatory analysis.
- Any question that weighs trade-offs or compares options.

The risk it guards against is specific. When a model answers a multi-step question immediately, it can be confidently wrong, and room to reason first addresses that.

*Skip it when the task is one of these:*

- Simple classification.
- Extraction.
- Boilerplate.

Thinking does not improve the results on these tasks. It only adds latency and token cost.

*How much thinking?* On Claude Opus 5, the `effort` parameter of the Claude API sets the depth, and it belongs inside `output_config`. There are five levels:

| Level | Note |
|---|---|
| `low` | |
| `medium` | |
| `high` | the default |
| `xhigh` | extra high |
| `max` | |

Two quick cases show the split. A request to compare three options and recommend one involves trade-offs, so thinking is worth its cost. A request to pull a list of names out of a paragraph is plain extraction, and thinking would make the call slower and more expensive with no gain in quality.